**Writing out a two-repository setup step by step**

For a Claude Managed Agents session that should mount both halves of an application, the Java work repeats per repository: set the URL, choose a mount path, supply the token, and build. The results are then wrapped and listed. These beta types from the Anthropic Java SDK are `BetaManagedAgentsGitHubRepositoryResourceParams` and `SessionCreateParams.Resource`.

```java
var frontend = BetaManagedAgentsGitHubRepositoryResourceParams.builder()
    .url("https://github.com/org/frontend")
    .mountPath("/workspace/frontend")
    .authorizationToken("ghp_your_github_token")
    .build();
var backend = BetaManagedAgentsGitHubRepositoryResourceParams.builder()
    .url("https://github.com/org/backend")
    .mountPath("/workspace/backend")
    .authorizationToken("ghp_your_github_token")
    .build();

var resources = List.of(
    SessionCreateParams.Resource.ofGitHubRepository(frontend),
    SessionCreateParams.Resource.ofGitHubRepository(backend));
```